The command channel of the Zoom Video SDK for Web carries custom messages, such as emoji reactions. An app gets a sender from `client.getCommandClient()` and passes a JSON string to `send`. Incoming messages fire `command-channel-message` with `text` and `senderName` in the payload. The Zoom plugin's example puts `JSON.parse` inside try/catch so that a message that is not JSON gets logged as plain text.

```javascript
const commandClient = client.getCommandClient();

const reaction = { type: 'reaction', emoji: '👍' };
await commandClient.send(JSON.stringify(reaction));

client.on('command-channel-message', (payload) => {
  try {
    const data = JSON.parse(payload.text);
    if (data.type === 'reaction') {
      console.log(`${payload.senderName} reacted with ${data.emoji}`);
    }
  } catch (e) {
    console.log('Non-JSON message:', payload.text);
  }
});
```